For an onboarding guide, Amara, the operations manager of a university chemistry department, needs to describe whether the highlighted skills in Claude Science start out on or off for new staff. A developer offers to trace how that baseline changed.

He calls `GET /v1/compliance/activities` on the Claude API and reads the `updates` arrays of `ClaudeOrganizationSettingsUpdated` activities. The `type` `claude_science_featured_skills_default_changed` records a change to the organization-wide default for featured skills in the standalone Claude Science desktop app.

```json
{
  "type": "claude_science_featured_skills_default_changed",
  "current_value": true,
  "previous_value": null
}
```

The boolean says whether featured skills not set individually are on for members. In this entry no organization-wide default existed before, so the plan default applied, and now such skills are on. Had `current_value` been null, the change would have removed the default and the plan default would apply.